**Q: I assumed you type one request into an AI and take whatever comes back. Is that what Claude Academy's small business course teaches?**

No. "AI Fluency for small businesses" treats working with AI as back-and-forth collaboration. The relevant idea is the Description-Discernment loop, which joins two of the four competencies in the 4D Framework (Delegation, Description, Discernment and Diligence). According to the course, this loop drives higher-quality outputs through an exchange between you and the AI. If better results are your goal, Description-Discernment is the loop to focus on. The other loop, Delegation-Diligence, guides responsible choices about when and how to use AI.